**A reminder one minute after Claude's last reply**

About 60 seconds after Claude completes a response in a Claude Code terminal session or background session, with no typing from you in between, Claude Code sends a notification of the type `idle_prompt`. If you step away while Claude works and want a nudge that it is done and waiting, set `"matcher": "idle_prompt"` on a `Notification` hook in a settings file such as `~/.claude/settings.json`. An empty matcher would instead run your command for every notification type.